**The thread is idle while a process is still alive**

A thread's status can leave `running` although something that an earlier call launched is still executing in the sandbox. That process may even have lasted past the call's timeout or past an interrupt. Its survival has a bound: after a few minutes in which no calls reach the sandbox, it may be stopped, whether or not a script is open. Such a process is a background process, and this is its behavior in cloud environments for Claude Managed Agents sessions with async tools (beta).